**Questions and answers for startup founders on scientific-problem-selection**

*Does this skill apply outside academic labs?*
Yes. The scientific-problem-selection skill, from the Bio-Research plugin in Anthropic's knowledge-work-plugins repository, lists startup founders among its users. The moments it names for them are company inception, pivot decisions and investor pitches.

*Which of the nine component skills should a founder use, and for how long?*
The suggested focus is Skills 1-4, which run from ideation through parameters, plus Skill 8 for communication. Initial planning takes 1-2 weeks, and the skill advises a quarterly revisit.

*What does Skill 8 deliver, and how does it differ from Skill 9?*
Skill 8, Integration & Synthesis, turns the work into a coherent plan and produces a Project Communication Package in 3-5 days. Skill 9, Meta-Framework, orchestrates the complete workflow, takes 1-6 weeks and produces a Complete Project Package.

*Is it acceptable to skip some skills?*
The framework's flexibility principle says the skills work independently, sequentially or iteratively, so a full sequence is not required.

*What else shapes how the skill works?*
Flexibility is one of seven design principles. Conversational entry offers three clear starting points. Thoughtful interaction means asking clarifying questions, with low confidence prompting additional input. Literature integration uses PubMed searches at strategic points for validation. Concrete outputs means that every skill produces tangible 1-2 page documents. Building specificity lets progressive detail emerge through targeted questions. Scientific rigor asks that claims about generality and feasibility be evidence-based.